**My test session's log line ends in "off reason=..." Does that mean the whole session ran unreviewed?**

Not necessarily the whole session. On a Claude Code self-hosted runner (self-hosted environments are in public beta on Team and Enterprise plans), an `auto mode server check` line ending `off reason=<reason>` tells you that at least one model request in that session went without auto mode's server-side classifier review. One unreviewed request is enough to produce it.

The `<reason>` part, such as `network_or_provider`, `variable_off` or `betas_off`, points to the fix. Without the review, an auto mode session can stop to ask for approval, have actions denied, or fall back to classifier requests that some accounts are billed for. The check needs Claude Code v2.1.341 or later on both runner and session, and the line's wording can change in any release.